Amara, a systems administrator at a publishing house, set up a laptop for an editor and copied his Claude folders onto it. His chats are missing, and the menu at the bottom of the app's sidebar names an organization that differs from the one on his old laptop.

The publisher runs Claude Desktop on third-party (3P) and configures it through the Enterprise Admin Console. After a data copy, the account menu at the bottom of the sidebar should show the same organization on both devices. When it shows another name, Amara looks for a managed profile that keeps the device off the admin console.

If she finds one, she removes it. The editor then relaunches Claude Desktop and signs in if the app asks. If there is no such profile, the editor instead chooses the publisher's organization from the account menu and signs in if the app asks.